An automation draft at an HVAC field-service assistant company reuses the secret that signs up new customers, fills in a profile identifier on every call, and runs the key procedure from start to finish. It is meant to connect the company's own storage to Anthropic's safeguards program.

All three choices need changing. When a platform connects its own bucket for Enterprise Frontier Safeguards (EFS) through the Admin API on Claude Platform, it follows the customer-owned storage steps with these settings:

- **Credential:** use one from "Authenticate your requests", not the credential for onboarding calls.
- **Bucket registration:** send no user profile ID.
- **Customer-managed key:** this is optional. If the company uses one, it creates and validates the key, then stops before the attach step. Attaching a customer-managed key is permanent.

The cloud-account part of the storage setup is still required.